The "Source attribution" rule of the legal-clinic memo skill, in Anthropic's claude-for-legal repository, tells Claude to tag every suggested citation in the memo scaffold with its origin. Citations retrieved from a legal research connector get `[Westlaw]`, `[CourtListener]` or the name of the MCP tool that retrieved them. Web-search citations get `[web search — verify]`. Citations recalled from training data get `[model knowledge — verify]`. Those supplied by the supervising attorney or the case file get `[user provided]`.